**The role of `fields.json` in PDF form filling**

`fields.json` connects the five steps of Anthropic's example PDF form filling workflow, written for an Agent Skill that bundles code. Step 1 extracts the form's fields and their locations into it. Step 2 edits it to add a value for each field. Step 3 validates it, and any errors must be fixed before continuing. Step 4 uses it to fill the form, and Step 5 checks the resulting PDF.

```bash
python scripts/analyze_form.py input.pdf                       # Step 1
python scripts/validate_fields.py fields.json                  # Step 3
python scripts/fill_form.py input.pdf fields.json output.pdf   # Step 4
python scripts/verify_output.py output.pdf                     # Step 5
```